In a procurement assistant, the `place_order` tool takes an argument named `approved`, and Claude sets it to true after it sees the finance lead's answer. The approval request is an async tool on the Claude Messages API, so it first returns `status: "running"` and the answer arrives later.

This home-made flag puts the decision in Claude's hands, and planted text can look like the pending answer. The application should refuse the order until its own records show that the approval passed. Where those records come from matters as much as the check. They are filled by the approver or the checking system itself, for instance when the finance lead clicks approve in the company's tool. Nothing that Claude sends may fill them, and neither may text that a tool passes on, such as a forwarded email that says "approved".